The dashboard for a newsletter-curation agent shows that 71% of its input tokens are billed at the discounted rate for repeated content. Its developer cannot tell whether that number is healthy.

It is low enough to investigate. With prompt caching on the Claude Platform, an agent loop that reads less than about 80% of its input from the cache should be checked for something breaking the cache.

Three reference points help set a target:

- Over a full day of real traffic, the median agent loop read 84% of its input from the cache.
- The top 10% of loops, coding or not, read 94% or more.
- Deep in a task, a well-built loop pays full price on under 1% of its input.

The developer looks for what is breaking the cache, then measures the cache-read share again against those figures.